An IT help-desk vendor wants Claude to change settings on test desktops. An engineer starts drafting a plan that gives Claude a hostname and remote-desktop login so the model can reach each machine, then can't find where in the request to put them.

That plan misreads the architecture. With the computer use tool (`computer_toolset_20260801`), Claude doesn't connect directly to the computing environment. The vendor's own application sits in the middle and does four things:

1. It receives Claude's tool use requests, which are `tool_use` blocks carrying `"toolset_name": "computer"`.
2. It translates them into actions in its computing environment.
3. It captures the results, such as screenshots and command outputs.
4. It returns those results to Claude.

The engineer's work therefore goes into that application: code that performs each action on the container or virtual machine and sends back one `tool_result` per `tool_use` block.